**An identity provider that won't let Claude Desktop register itself**

When the identity provider (the vendor's OAuth service) for a remote managed MCP server lacks dynamic client registration, Claude Desktop cannot enroll itself, so the administrator creates the client. It should be a public client, of native or desktop application type, carrying no secret. Its redirect URI is `http://127.0.0.1:53280/callback`. The client's ID then goes into **Client ID**, with the server's **OAuth** menu set to **Bring your own client**. This covers providers that accept token requests without a secret.